**Q: After upgrading our Claude Code self-hosted runner, git reads fail in one repo and submodule searches get refused. Anything known?**

Yes, this was flagged as a breaking change. Claude Code 2.1.353 (December 18, 2026) changed how the self-hosted runner handles git reads made without workspace trust, in two ways:

1. They fail when the repository uses a split index.
2. They refuse to search submodules.

The first problem has a git fix. This command undoes the split index:

```
git update-index --no-split-index
```

That command addresses only the split index failure, not the refusal to search submodules. Both restrictions apply to git reads that happen without workspace trust on the self-hosted runner.